Changing the token `trigger` midway through a Claude message thread, or adding compaction only after the thread grows long, breaks the setup rules for threshold compaction (beta). The settings are fixed fields that begin on the create request and repeat unchanged on all later ones. A thread behaves normally until the trigger is reached. What must be repeated is the `compact_20260112` edit plus the beta headers `message-threads-2026-08-12` and `compact-2026-01-12`.